**Q: I have a list of test tasks and a prompt I want to try on Claude. What's the actual process for evaluating the prompt?**

A prompt evaluation pipeline has four steps, repeated for every test case in your dataset. First, take one test case, such as the question "What's 2+2?". Second, merge it into your prompt template, which has a placeholder where the task goes. Third, send the completed prompt to Claude and capture the reply, for example "2 + 2 = 4". Fourth, pass that output to a grader, the component that judges the response and assigns it a score. The Claude Academy course "Building with the Claude API" builds its eval pipeline around this workflow of dataset, prompt template, Claude and grader.